**Finding a session's pull request and state in Claude Code**

To see which existing pull request a session has pushed to, commented on, merged or edited, Claude Code began providing a link on July 8, 2026, in version 2.1.205. That release also replaced the raw tool call text in each row with a headline written by a classifier and a state word in color. Both appeared in agent view, `claude agents`.